Before a brewery's inventory agent goes into its busy season, its developer wants a terminal printout of everything it remembers: folder names, file names, sizes, and a short fingerprint to compare from one week to the next.

On Claude Managed Agents that knowledge lives in a memory store (public beta), a set of text files kept across sessions. Listing it in the Python SDK yields two entry types, so the loop branches on `type`:

```python
for m in client.beta.memory_stores.memories.list(store.id, path_prefix="/"):
    if m.type == "memory":
        print(f"{m.path}  ({m.content_size_bytes} bytes, sha={m.content_sha256[:8]})")
    else:  # "memory_prefix"
        print(f"{m.path}/")
```

A `memory` entry exposes `m.path`, `m.content_size_bytes` and `m.content_sha256`. A `memory_prefix` entry is a directory-like node, and only `m.path` is available on it. The first eight characters of the hash serve as the fingerprint. The SDK attaches the `agent-memory-2026-07-22` beta header without extra code.